An engineer evaluating plugins for his company's marketing team wants to understand how the brand search is handed off internally and what information travels with it.

In the Brand Voice plugin, the discover-brand skill delegates the search. It tells Claude to launch the discover-brand agent, which carries out the discovery autonomously, via the Task tool. Four inputs go with the launch: the company name, taken from settings or user input; the enabled platforms; the search depth; and any known URLs or locations to check first. This delegation comes after the skill has read the settings file `.claude/brand-voice.local.md` if one exists, validated which platforms are connected, and confirmed scope with the user. A link that a marketer mentions during that confirmation is therefore the kind of location passed along to check first.